**Q: I inherited a preserved-thinking migration with no notes. What should have been pinned down before anyone changed code?**

Two groups of facts. The first is the assumptions: scope, traffic classes, platform and model, enforcement status, and quality bar. The second is the baseline, measured on a captured slice of conversations: the share of conversations with a break, the distribution of the turn where the first break occurs, and the slice's replayed-thinking coverage. A break means that an edit to earlier content invalidated `thinking` blocks on a Claude API model with preserved thinking, such as Claude Fable 5.1. The baseline counts conversations because a stale block fails on every request that replays it, which inflates per-request numbers.